**Review depth: `/code-review` versus `/code-review ultra`**

`/code-review`, Claude Code's local review, goes as deep as its effort argument asks; depth scales with that argument. `/code-review ultra` works differently. It starts ultrareview, a research preview feature that launches a fleet of reviewer agents in a cloud sandbox, and each reported finding is independently reproduced and verified. Because of that verification, its results focus on real bugs rather than style suggestions.